Who decides whether an employee can use a particular Model Context Protocol (MCP) server? In a standard deployment each user authorizes access independently, but an organization can move that authority to its identity provider (IdP). The IdP then grants or denies access according to organizational policy, settling both which servers are reachable and the conditions that apply. Placing the IdP in this authoritative role is the work of MCP's Enterprise-Managed Authorization extension.